The code execution tool on the Claude API is used through `/v1/messages` with the `code_execution` tool. It is not eligible for zero data retention (ZDR), under either Legacy ZDR or the beta Enterprise Frontier Safeguards ZDR (EFS ZDR), and it is not eligible for HIPAA readiness. Code execution runs in persistent containers, and the container data is retained for up to 30 days.